**When the product analytics APIs are the wrong tool**

*My backlog has two tickets: "chart token cost" and "audit trail of user actions." Do the Claude Code or Enterprise analytics APIs handle these?*

Each ticket has a better-fitting API. Token usage and cost data belongs to the Usage and Cost Analytics API, which serves Claude Console organizations and Claude Enterprise organizations alike.

The audit trail is a job for the Compliance API, which is meant for governance and auditing: individual user actions, raw activity events, and conversation content. The Claude Code Analytics API and the Claude Enterprise Analytics API are aimed at product analytics, such as productivity, engagement, and adoption metrics.